**I don't want delegation, just a stronger model looking over the plan before my Claude Managed Agents agent commits. Does that exist?**

That is the advisor, part of the Managed Agents beta. It is a model the session's primary thread can consult mid-turn for strategic guidance: planning an approach, getting past an obstacle, or reviewing work before finishing. The agent still does the work.

You have to opt in, because `advisor` in the agent's `multiagent` block is disabled by default. The enabled form has exactly two fields, `type` and `model`:

```json
{
  "multiagent": {
    "type": "multiagent_20261001",
    "advisor": { "type": "enabled", "model": "claude-opus-5-6" }
  }
}
```

To rule out delegation too, set `subagents` and `workflows` to `{"type": "disabled"}`, as both default to enabled. Advisor models aren't available on Amazon Bedrock.